# Troubleshooting: the security-guidance plugin says nothing about old code

**Symptom.** You installed the security-guidance plugin in Claude Code, opened a long-lived repository, and saw no findings about code that was there beforehand.

**Cause.** The plugin reviews changes Claude makes. It consists wholly of hooks, which run code at set points in Claude's loop:

| Hook | Job |
| :- | :- |
| `SessionStart` | Sets up the Python environment |
| `UserPromptSubmit` | Captures the working-tree baseline for the end-of-turn diff |
| `PostToolUse` on `Edit`, `Write`, `NotebookEdit` | Runs the per-edit pattern match |
| `Stop` | Reviews the turn's diff in the background |
| `PostToolUse` on `Bash` (`git commit`, `git push`) | Reviews the commit or push in the background |

None of these hooks starts a scan of the whole repository.

**Fix for one area.** Ask Claude directly in a session:

```text
Review the src/auth directory for vulnerabilities.
```

**Fix for the whole repository.** Use the Claude Security plugin. It performs a deep, on-demand, multi-agent vulnerability scan of a repository or a diff, and its findings and patches are independently reviewed.

**A fix that falls short.** `/security-review` is a one-time, single-pass check that looks only at the current branch's changes, so existing code the branch never touched is out of scope.

**Boundary.** Whether you ask Claude or use the Claude Security plugin, the review reads the source code in your checkout. A live site or deployed service is not examined.

**Building your own check.** The plugin's code, at `plugins/security-guidance` in the GitHub repository `anthropics/claude-plugins-official`, is a working example of a hook that runs a separate model call and feeds what it returns back into the session.